**I assumed Anthropic goes hunting for information on specific people to feed into Claude. Is that what happens?**

That isn't what Anthropic describes. When it gathers material to train models such as Claude, it is not looking for information about particular individuals. Some of that material does contain personal data anyway, and Anthropic calls this incidental. The examples it gives are names, contact information, and work or biographical details, which can turn up in sources such as public websites. So personal data can be present in the training material without having been sought out. Anthropic states this in its privacy guidance for consumer products such as Claude Free, Pro and Max.